**`multiagent.type` set to `multiagent_20261001` (Python)**

`multiagent_20261001` is the value of `multiagent.type` under which an agent in Claude Managed Agents (beta) gets dynamic workflows, programs the agent writes to run many agents in the background. Set the type and enable `workflows` when defining the agent. Both `workflows` and `subagents` start out on with this type, so this Python agent can also delegate; adding `"subagents": {"type": "disabled"}` leaves it with dynamic workflows only. On Amazon Bedrock the `multiagent` block takes only the `coordinator` type.

```python
agent = client.beta.agents.create(
    name="Contract Reviewer",
    model="claude-opus-5-6",
    system="You review contracts. For more than a few, start a workflow run.",
    tools=[{"type": "agent_toolset_20260401"}],
    multiagent={"type": "multiagent_20261001", "workflows": {"type": "enabled"}},
)
```